To see which plugins you could add to Cowork, select **Discover**. By default you browse Anthropic's official catalog, though you aren't restricted to it, since you can add further marketplaces by entering a URL. Browsing, installing, and uploading all happen in one place: open **Customize** from the sidebar and choose the **Plugins** page.